Integration tasks were finished 70% faster when junior developers had Claude's help, even though those developers started with no prior knowledge of the complex product involved. The number applies to that group and that kind of task, and it comes from the pilot program at Palo Alto Networks, as reported in Anthropic's case study on the company's use of Claude on Google Cloud.